**Early returns in the Zoom plugin's VideoCall example**

The `VideoCall` component, the complete `@zoom/videosdk-react` example in the Zoom plugin for Claude, checks three values from the `useSession` hook before it renders any call UI. It shows "Joining session..." when `isLoading` is true, the error's message when `isError` is true, and "Not in session" when `isInSession` is false, testing them in that order.

```tsx
if (isLoading) {
  return <div className="loading">Joining session...</div>;
}

if (isError) {
  return <div className="error">Error: {error?.message}</div>;
}

if (!isInSession) {
  return <div>Not in session</div>;
}
```